**Q: More emphasis can't hurt, can it? I was going to keep "always use your tools whenever possible" in the prompt as a safety net on Claude 4.6.**

It can hurt. Lines like that are anti-laziness prompting: guidance written to push earlier Claude models toward more thorough work or more aggressive tool use. Claude 4.6 models are more proactive, so they might overtrigger on instructions that previous models needed, and your safety net could produce more tool use than you intended.

When you migrate, go through the prompt for anything urging extra thoroughness or heavier tool use and reduce it. Pair that with a specific description of the behavior you do want in the output.